**How long is AI Fluency for educators, and do I get anything for finishing?**

The Claude Academy course "AI Fluency for educators" takes about 1.5 hours and includes 1 quiz. Once you finish the course, you have the opportunity to take a final assessment and earn a completion badge. So if you are fitting it around a teaching schedule, plan for roughly an hour and a half of course time, and take the final assessment afterward if you want the badge. The course is meant for faculty, instructional designers, and education leaders.